**Q: Besides training on data and human review, what policy conflicts does /vendor-ai-review look for?**

The `/vendor-ai-review` skill in Anthropic's ai-governance-legal plugin (claude-for-legal repository) lists two more common conflicts in its AI policy consistency check. The first concerns vendor lists: the vendor is missing from the company's approved vendor list, or it appears on the company's blocklist. The second concerns disclosure: the company's AI policy requires disclosure to affected parties, but the vendor's terms impose a confidentiality obligation on AI system capabilities that would prevent that disclosure. In both cases Claude is told to flag the mismatch, since either the policy or the vendor terms has to change.